**Do I have to write my own paging loop to see every credential on a Claude Tag Bundle in Python?**

The Python SDK does it for you. `list` returns a paginated list, newest credential first, and a `for` loop fetches further pages as needed. Use it to audit a Bundle or to find a credential's `apc_` ID. With that ID, `retrieve` fetches just the one:

```python
import anthropic

client = anthropic.Anthropic()

credentials = client.beta.organization.claude_tag.bundles.credentials.list(
    "capp_011CZkZjLP1cWxj5EtMmdgbq"
)
for credential in credentials:
    print(credential.id, credential.display_name)

credential = client.beta.organization.claude_tag.bundles.credentials.retrieve(
    "apc_01SvpyRQK3nN6eH9uhRA7n1q",
    bundle_id="capp_011CZkZjLP1cWxj5EtMmdgbq",
)
print(credential.display_name)
```

Both calls are reads, so the Enterprise Admin API key in `ANTHROPIC_API_KEY` needs `read:claude_tag`. The Claude Tag API is in beta and restricted to Claude Enterprise organizations.